A Yoodli session begins when a rep starts an AI roleplay and the system loads three things that the organization has defined: the scenario, the persona and the evaluation framework. The persona might be a skeptical buyer, a frustrated customer, or a direct report in a difficult performance conversation. During the roleplay, the system converts speech to text, generates the persona's next response in real time, and tracks signals like pacing, filler words and conversational structure.